An orchestra's administrator saved two edits to the program-notes plugin in claude.ai a month apart. The first reached staff unprompted and the second never did, which the developer files as a bug. Both outcomes fit the Claude Enterprise rules for an organization-owned plugin whose pin, the fixed choice of served version, was last set in claude.ai.

The deciding factor is the plugin's newest version just before the save. If that was the served version or a waiting version (one held for its content scan), the saved version might become the served version without anyone choosing it, and `served_version_pinned` stays `true`. If it was another version, the save is stored and not served until someone chooses it. Here the developer had uploaded a build through the Plugins API between the edits and never promoted it. Choosing the second edit in claude.ai or with `POST /v1/organizations/plugins/{plugin_id}` serves it.